Moving client code from Anthropic's hosted Claude Managed Agents service to a server that your own team runs takes two changes: point the base URL at that server's address, and authenticate with the server API key instead of a Claude API key. The API itself is identical on both, so the official SDK, cURL and the `ant` CLI all remain usable as clients. This deployment option is called self-hosted Claude Managed Agents.